The memory tool in the Claude API lets Claude save notes in files that live outside the conversation. It matters for long-running AI agents that use compaction, the feature that replaces an agent's older messages with a summary written by Claude. A summary keeps the gist of the work but can omit a detail the agent needs later, such as a rule set at the start of the task. Because memory files aren't part of the conversation, Claude can still read a saved rule after a compaction. Only details that were actually saved come back this way.